The operations director at a pension manager has been asked whether AI tools would pay off, and he would like to hear from a large investor that has already deployed them and checked the results. Anthropic offers an on-demand webinar that fits this need, titled "Transforming the world's largest sovereign wealth fund with Agentic AI: NBIM's journey with Anthropic and AWS." In it, Norges Bank Investment Management (NBIM) shares its firsthand experience of deploying AI and measuring its impact. Anthropic and AWS add technical insights. The NBIM speakers are Stian Kirkeberg, Head of ML and AI, and Regina Jarstein, Head of Service Provider Management. The webinar is listed at https://claude.com/resources/webinars/nbim-ai-journey.